**Code review: a C# handler that starts Claude Managed Agents sessions**

The submitted handler runs on every incoming request and uses the beta Managed Agents methods of the Anthropic C# SDK. `toolset` and `environmentId` are defined elsewhere.

```csharp
var agent = await client.Beta.Agents.Create(new()
{
    Name = "Coding Assistant",
    Model = new BetaManagedAgentsModelConfigParams { ID = "claude-opus-5-6" },
    System = "You are a helpful coding assistant.",
    Tools = [toolset],
});
var session = await client.Beta.Sessions.Create(new()
{
    Agent = agent.ID,
    EnvironmentID = environmentId,
    Budget = new() { MaxListCost = new() { Amount = "25", Currency = "USD" } },
});
```

**Agent creation is in the wrong place.** The call itself is well formed: `Name`, a `Model` built from `BetaManagedAgentsModelConfigParams`, `System` and `Tools` are all correct. Agents persist, though, so this one should be created once and reused through its ID. Move the definition into a version-controlled file synced with `ant apply`, which is the recommended route for agents and environments alike. If it must stay in C#, move it to setup code and store the ID.

**The budget is a hundred times too small.** The author intended $25.00, but `Amount` is in cents, so `"25"` is 25 cents. Change it to `"2500"`. Keeping `Budget` inside the create call is right, since a budget can't be added once the session has been created.

**No beta header is needed.** The absence of a header in this code is fine. Methods under `client.Beta`, including the two used here, add their beta header automatically.